**Q: What exactly goes in `data` for a Claude image: a file path, bytes, or text? And is the `.decode("utf-8")` I keep seeing part of it?**

It takes text. In a Claude API base64 image source, `data` holds a base64 string, and `.decode("utf-8")` is the step that produces it. After `import base64`, the Python pattern has three steps: open the file with `"rb"` (binary read), encode its bytes with `base64.standard_b64encode(f.read())`, and convert the result to text with `.decode("utf-8")`.

```python
import base64

with open("image.png", "rb") as f:
    image_data = base64.standard_b64encode(f.read()).decode("utf-8")

source = {"type": "base64", "media_type": "image/png", "data": image_data}
```

That `source` object goes inside an image content block, `{"type": "image", "source": source}`, in the user message sent through `client.messages.create`. The file path itself is used only to open the file.